Code that chains `.asResponse()` onto `client.messages.create()` can't be carried over unchanged to the helpers of the Anthropic TypeScript SDK. That method belongs to `APIPromise`, and helpers such as the streaming helper and the beta tool runner return something else. Each has its own way to the response headers. For `client.messages.stream()`, call `.withResponse()` on the stream. For `client.beta.messages.toolRunner()`, use SDK middleware.

```typescript
const client = new Anthropic();

const stream = client.messages.stream({
  max_tokens: 500,
  messages: [{ role: "user", content: "Tell a short story" }],
  model: "claude-opus-5-6"
});
await stream.withResponse(); // not .asResponse()
```